**Troubleshooting: the LLM judge rejected an answer that looks mostly right**

*Context.* The end-to-end evaluation in the Claude Cookbook's Retrieval Augmented Generation (RAG) guide of July 2, 2024 has a judge model compare each generated answer with a reference answer. In the recorded run the judge was Claude 3.5 Sonnet and the generator was Claude 3 Haiku.

*Symptom.* An answer contains accurate material and still receives a false verdict.

*Cause 1: one of the expected items is missing.* The judge gave no credit for partial answers when a critical element was absent. One question concerned the cell-based CLAUDE function. The reference named two ways to specify API parameters: as additional arguments after the prompt and model, and by passing an API key for a specific cell with "api_key". The generated answer gave only the first way and was marked false.

*Cause 2: the central concept is missing.* Another reference answer said that a pretrained model is not inherently good at following instructions or answering questions, and that RLHF (reinforcement learning from human feedback) was used to create the helpful and safe Claude assistant. The generated answer mentioned "finetuning and optimization" and discussed API integration and versioning, never named RLHF, and failed.

*Cause 3: an addition that the reference does not support.* Here Claude 3.5 Sonnet was inconsistent. It usually accepted elaboration, yet it rejected one answer that listed a developer community alongside the expected multimodal cookbook and API reference documentation. The judge acknowledged that the extra point did not contradict the reference and marked the answer false anyway.

*What to check.* Read the judge's explanation for the failed question. It shows whether the verdict came from an omission or from an unsupported addition.